**Joining a forty-message thread late**

A project engineer is added to a supplier discussion that has run for three weeks. He starts copying lines into a notepad to work out what was agreed.

The Claude for Outlook add-in can summarize the thread instead. Claude reads the entire conversation, including every reply and forward, and reports what has been decided, what is still open, and who owes what. He can ask "What's been decided and what's still open?" or "Who owes what on this thread?"

Every claim cites the specific email it came from. Selecting a citation opens that message in Outlook, so he can check a commitment against the original wording before he relies on it.

Claude for Outlook is generally available on Pro, Max, Team, and Enterprise plans, not on Free, and requires Exchange Online through Microsoft 365.